**While debugging my Inference hooks server I've been dumping each file frame to our app logs. Anything I should strip?**

Yes, three fields: `actor`, `file_name`, and `content`. Each can contain personal data, so leave them out of general-purpose logs.

A file frame is the request your AI security server receives for an upload covered by a file check (beta, Claude Enterprise organizations only). Its `actor` can look like this:

```json
{
  "type": "user",
  "id": "user_01AbCdEfGhIjKlMnOpQrStUv",
  "email_address": "alice@example.com",
  "groups": [{ "name": "Finance" }]
}
```

The other two sit in the `file` object. `file_name` is the name the caller gave or the upload route set, and `content` can hold the whole file in base64. Logging the raw request body captures all three at once.